Recording a Zoom meeting, transcribing it or processing it with AI can be done from the meeting's raw audio and video data. One kind of bot with access to that data attends as a real participant, so it appears in the participant list. This is the Zoom Meeting SDK bot, according to the Meeting SDK Bot (Linux) guide in the partner-built Zoom plugin for Claude.